Pricing configuration for cache writes and long prompts got more specific keys in Claude Code 2.1.334, while the earlier keys kept working. Gateway operators write the names with underscores, as `cache_write_5m`, `cache_write_1h` and `long_prompt`, under the gateway's `pricing.overrides`. The camelCase versions are `cacheWrite5m` and `cacheWrite1h`, plus `longPrompt` for Haiku 5.5, and these go in Claude Code's `modelPricing`.